An app built on the Zoom Video SDK UI Toolkit can learn that the view mode changed through `onViewTypeChange()`, and that the toolkit was destroyed through `onSessionDestroyed()`. A successful join is reported by `onSessionJoined()` and the end of a session by `onSessionClosed()`. For events of the underlying Video SDK, the subscription method is `on()`, and unsubscribing is done with `off()`. The ui-toolkit skill in the partner-built Zoom plugin uses two of these listeners in its minimal example:

```javascript
uitoolkit.onSessionJoined(() => console.log("Joined"));
uitoolkit.onSessionClosed(() => uitoolkit.destroy());
```